Three URL paths carry all store-level management of persistent, cross-session memory in Claude Managed Agents (beta). On `/v1/memory_stores`, `POST` creates a memory store and `GET` lists stores; these are CreateMemoryStore and ListMemoryStores. On `/v1/memory_stores/{memory_store_id}`, `GET` fetches details, `POST` updates and `DELETE` removes, under the names GetMemoryStore, UpdateMemoryStore and DeleteMemoryStore. The third path, `/v1/memory_stores/{memory_store_id}/archive`, takes a `POST` for ArchiveMemoryStore, which cannot be undone. Together the six operations form the Memory Stores API.